**slack-gif-creator**

slack-gif-creator is a skill in Anthropic's anthropics/skills repository on GitHub, defined in `skills/slack-gif-creator/SKILL.md`. Skills are folders of instructions, scripts and resources that Claude loads dynamically for specialized tasks. This one supplies knowledge and utilities for creating animated GIFs optimized for Slack, in three forms: constraints, validation tools and animation concepts. Its description says to use it when users request animated GIFs for Slack, and gives the sample request "make me a GIF of X doing Y for Slack."